**How to Use the Notion Plugin in Claude Code**

Once the Notion plugin for Claude Code is installed, there are two ways to put it to work: slash commands, which are commands that begin with a forward slash, and direct requests to Claude.

**Option 1: Run a slash command.** The plugin's marketplace listing gives these three as examples:

```
/notion-search
/notion-create-page
/notion-query-database
```

- To find content anywhere in the workspace, use `/notion-search`.
- To draft a new document, use `/notion-create-page`.
- To pull data out of a Notion database, use `/notion-query-database`.

**Option 2: Ask Claude directly.** A command is not the only route. You can simply ask Claude to search your Notion, create documentation, set up task tracking, or document code changes in your team's knowledge base. After finishing a change to the codebase, for example, you could ask Claude to write that change up in the team's Notion knowledge base.

**What the plugin can reach.** The listing says the plugin lets you search the whole Notion workspace, retrieve pages and databases, make new documents, update content that already exists, and manage rows in databases. You do all of this from your development environment, with no need to leave it.